A C++ veteran is asked to write the bridge that lets his team's C# app talk to Zoom's native SDK on Windows, and he wants to know what that bridge must contain. The "SDK Wrappers and GUI Integration" guide in the Zoom plugin, from Anthropic's knowledge-work-plugins repository, lists three things in its C++/CLI wrapper layer, `zoom_sdk_dotnet_wrap.dll`:

- managed ref classes with `^` handles,
- native C++ classes that call the Zoom SDK,
- event bridging from `std::bind` to C# delegates.

The layer holds both kinds of code because it faces both sides: a managed/unmanaged boundary with the C# application above it and a native C++ interface with the SDK below it. The guide's example shows the managed syntax he will write, such as `public ref class ZoomSDKManager sealed` with a method `bool Initialize(String^ sdkDllPath);`, where `String^` is a handle to a managed string.